Once a math standard is resolved through the Learning Commons Knowledge Graph, it has to be checked against the teacher's request, and three values are kept. The statement is saved word for word, never paraphrased, for the meta block. The code is saved too. The third value is needed by each subsequent Knowledge Graph call in the k12-check-for-understanding skill from anthropics/k12-teacher-skills, and it is the `caseIdentifierUUID`.